During a Monday meeting, a hospital group's head of infrastructure is asked what state the organization's machines are in right now. The only answer he has is a spreadsheet from last week. Tanium Cloud, a product in the Claude Marketplace, is aimed at this gap. According to its listing, Tanium gives IT and security operators "accurate, real-time visibility and machine-speed control over every endpoint at any scale." Endpoints are the devices an organization runs, and the full set of them is its endpoint estate. The listing says an operator can get a real-time view of that entire estate in seconds. The claim has two parts: seeing the devices as they currently are, and controlling them at machine speed. Both are the listing's own description of the product.